**I assumed the browser inside the Claude desktop app just shares my normal browser's sessions. So Claude can already get into everything I'm logged in to, right?**

No. Claude's built-in browser, the one in the desktop app's side panel, is kept separate from your own browsers. While working in it, Claude has no view of the logins held in those browsers unless you decide to import them. You can import cookies and site data so that sites open already signed in, provided your Team or Enterprise organization allows cookie import, or you can sign in to a site directly in the built-in browser. Claude in Chrome, the extension, is the option that works with accounts you're already signed in to.